**URL pattern** is an option for a Claude connector listing in which the developer supplies an anchored regular expression that every customer's server URL must match. For example:

```
^https://[a-z0-9-]+\.mcp\.example\.com/mcp$
```

Each user types their own URL when connecting, and Claude accepts it only if it matches the expression. Write the host part of the pattern in lowercase. Claude lowercases the host of the entered URL before running the check.